Last quarter, a developer at a car-wash chain redirected her terminal Claude calls to a debugging address while fixing a review-reply script. The export line is still in her shell profile. She considers it harmless clutter, since she no longer thinks about that address.

It should go. On Claude Models on Google Cloud (Anthropic managed), the `ant` CLI takes its URL override from `--google-cloud-base-url` or `ANTHROPIC_GOOGLE_CLOUD_BASE_URL`, and the URL set there receives the Google token. While the variable remains, her Google access token is sent to the old debugging address.

```bash
unset ANTHROPIC_GOOGLE_CLOUD_BASE_URL
```

She should delete the line from her profile too, and make sure the project and workspace ID are set. For any future redirect with `ant` 1.43.0 or later, that flag or variable is the one to use, because `--base-url` and `ANTHROPIC_BASE_URL` aren't used on this platform.